A climbing gym group has a live deployment, a paused staging copy in the same cluster, and a pair of Docker Compose machines at head office. Its developer ran one command in one terminal and called the inventory finished.

Before a certificate authority (CA) on a Claude Enterprise MCP tunnel is revoked, the list of CAs in use must cover every install of that tunnel. Stopped installs count, and so do installs that share a cluster or host.

Print the CA fingerprint separately for each. On Helm, use that install's own name and cluster context. On Docker Compose, work from its own deployment directory. An added host uses the CA of its first host.

Omissions are costly, because revoking a CA that's still used makes requests fail immediately. On research preview tunnels, this procedure needs release 3.0.0 or later.